Cowork is the alternative that the README of the computer-use-best-practices quickstart, in anthropics/claude-quickstarts, recommends to a particular group of readers. Those who want computer-use functionality with built-in safeguards and user-in-the-loop controls, rather than a teaching scaffold, are told to use it, with a link to https://claude.ai/downloads. The quickstart itself is a reference implementation whose agent has no such safeguards.